An older script still adds workspace members through the Claude Admin API using an API key, although keys can't perform sensitive actions by default and no admin remembers allowing it. A likely reason is that Anthropic enabled the exception in certain organizations to keep existing scripts running. Admins can confirm by opening the Claude Console's Security page and checking **Allow API keys to perform sensitive actions**. If it's on, a leaked key could perform those actions as well.